Members of a transit workers' union read arbitration decisions through a mobile app, where Claude condenses each one. Bus drivers write in to ask what half the terms mean. A steward raises a second issue: one digest gave the union's argument three paragraphs and the employer's a single line, which left members surprised by the outcome.

Two success criteria for legal summarization apply. Readability means the text is clear and easy to understand, and when the audience is not made up of legal experts, the summary should leave out legal jargon that could confuse them. Bias and fairness means the summary presents an unbiased and fair depiction of the legal arguments and positions.

The app's developer adds both criteria to the assessment of Claude's summaries. A driver checks sample digests for confusing terms, and the union's lawyer checks that each side's position is fairly described.